Smart reports in Claude Enterprise let a user choose which products to include when Claude reads a sample of a team's transcripts and groups the work into workstreams. One condition narrows that choice. If the organization has zero data retention for Claude Code, a report can cover chat and Cowork, but it cannot cover Claude Code.